**Will AI help for teachers be tested on real students?**

An education researcher who reviews grant proposals wants to know whether any large nonprofit plans to measure an AI tool for teachers with a rigorous study involving many students.

Anthropic's customer story on Pratham, the education nonprofit founded in India, describes one such plan. It reported that the partnership between Anthropic and Pratham was already expanding, and that Anthropic would support Pratham's Tech in TaRL initiative. TaRL stands for Teaching at the Right Level. Tech in TaRL is an AI-powered teacher support system, and a randomized controlled trial was planned for several thousand students.

The researcher should record the trial as planned, since the story gives no results from it. The same story says Pratham's methods have been validated through more than 10 randomized controlled trials, including studies by MIT's J-PAL.